`jti` on the Compliance API activity `claude_code_runner_pool_proxy_key_minted` is the unique identifier of a newly minted agent proxy key, namely the key's JWT `jti` claim, and it can be used to revoke that key later. An agent proxy key is what a customer-run agent proxy trades for short-lived proxy tokens. The same activity carries `runner_pool_id`, the self-hosted Claude Code runner pool the key was minted for, and an optional `expires_at` date-time giving when the key expires.